# Worked example: a Claude Code plugin update that skips its dependencies

Priya has the environment variable `CLAUDE_CODE_DISABLE_NONESSENTIAL_TRAFFIC` set, and she updates a Claude Code plugin from a marketplace named `acme-tools`. The output contains a `still unresolved` list naming `formatter` and `linter`, followed by this sentence:

```text
Dependencies are not installed while non-essential traffic is turned off.
```

The two parts of the output say different things. A line of the form `... still unresolved: <names>` reports that the named dependencies aren't met. The sentence after it gives the reason in this case: with `CLAUDE_CODE_DISABLE_NONESSENTIAL_TRAFFIC` set, the plugin update installed no dependencies.

Priya runs `claude plugin list` in her shell to see each error separately. It prints `Dependency "formatter" is not installed` and a matching line for `linter`. That message leaves two options, which are installing the dependency or uninstalling the plugin that declares it. She wants the plugin, so she installs each listed dependency from the shell:

```shell
claude plugin install formatter@acme-tools
claude plugin install linter@acme-tools
```

Her marketplace was already registered. In the general `is not installed` case where the dependency's marketplace is unregistered, the fix is to add the marketplace and run `/reload-plugins` in the session, which installs the dependency if it can be resolved.

To check the result in machine-readable form, she runs:

```shell
claude plugin list --json
```

A plugin that still had problems would carry an `errors` field holding the messages and an `errorDetails` field with a `type` for each one. A missing or disabled dependency has the type `dependency-unsatisfied`, and an installed dependency outside the declared range has `dependency-version-unsatisfied`.